Checkatrade's plugin listing in the Claude marketplace gives examples of the jobs it can find UK tradespeople for. They include a leaking or dripping tap, a broken boiler, no hot water, a blocked drain or toilet, a burst pipe, faulty wiring, a tripping fuse box, a roof leak or missing tiles, and damp. The listing also mentions odd jobs for a handyman, repairs and emergency callouts, along with bigger projects such as a renovation, a loft conversion or an extension.